**Q: I'm new to this. Does Anthropic's strip profile skill show how to code the charts, or does it only name chart types?**

It shows working patterns. The fsi-strip-profile skill, part of the investment-banking plugin in the anthropics/financial-services GitHub repository, builds strip profiles (information-dense company profile slides for pitch books) with PptxGenJS. It includes code examples for three charts: a horizontal bar, a pie and a line. All three call `slide.addChart()` with a chart type, an array holding a series of `name`, `labels` and `values`, and an options object. The type is `pptx.charts.BAR`, `pptx.charts.PIE` or `pptx.charts.LINE`, and the numbers are sample data.

```javascript
slide.addChart(pptx.charts.PIE, [{
  name: 'Product Mix',
  labels: ['Footwear', 'Apparel', 'Equipment'],
  values: [68, 29, 3]
}], { x: 5.0, y: 4.1, w: 4.5, h: 3.0 });
```